**Comparison: Stale Remote Tiles Versus Post-Upgrade Build Failures in Zoom Video SDK Android Apps**

Four problems make up the Video SDK Android troubleshooting guide in the Zoom plugin, a partner-built Claude plugin kept in Anthropic's `knowledge-work-plugins` repository. They are a token that is invalid or a join that fails, local video or audio that will not start, remote tiles that do not update, and build problems following an SDK upgrade. The last two differ in when they appear and in where the guide sends the developer.

| | Remote tiles not updating | Build problems after SDK upgrade |
|---|---|---|
| When it shows up | While the app is running | When building, after the Video SDK is upgraded |
| First check | Validate event listener registration order | Recheck dependency conflicts and packaging options |
| Second check | Drive tile updates from participant/media events, not static snapshots | Revisit keep rules and ABI packaging configuration |

A remote tile is the on-screen view of another participant. For tiles that stop reflecting the session, the guide's advice concerns event handling. An event listener is code registered to be notified when something happens, and the order in which listeners are registered should be validated. Tile updates should come from participant and media events, not from a static snapshot, which is a one-time picture of the session's state.

The upgrade problem sits in the project's build setup instead. The guide says to look again at conflicts between dependencies and at the packaging options. It also says to revisit the keep rules, which tell code shrinking what must be preserved, and the packaging configuration for ABIs (application binary interfaces, which determine the processor types that native code is built for).